**Where a new piece of software work is first written down**

A team following Anthropic's AI-native SDLC playbook (Claude Academy) needs a starting record that people can read, that lives in version control, and that the following stage can consume right away. That record should state the desired thing, the reason for it, and the limits that apply, phrased the way the person who raised it would phrase them. The playbook meets this need with a Markdown proto-spec, an early form of a specification, saved under the name `intent.md`.